Priya, an editor at a trade magazine, works with Claude in the #features Slack channel and in a direct message. She knows it saves notes as it goes, and she wonders whether they all land in one pile.

They don't. Claude Tag's memory, which Anthropic stores for each paired Slack workspace, has three parts:

- The notes Claude saves for each channel
- The workspace notes it saves from public channels
- Separate notes for each direct-message conversation

Her direct message therefore has its own notes, apart from those for #features. Memory is also distinct from session transcripts, the full records of a conversation's work. The Enterprise setting **Retention period for Claude Tag sessions** can delete inactive sessions but doesn't delete memory, which stays until an action in Slack or the Claude admin settings deletes it.